**Two ways Claude Code keeps you safe**

People who let Claude Code edit files and run commands tend to have two concerns. One is reversing a file change that turned out wrong. The other is deciding which actions Claude may take without checking first. Claude Code answers each with its own mechanism. Undoing file changes is the job of checkpoints, and limiting what proceeds without a question to you is the job of permissions.